A company sells an invoice reader that customers install in their own cloud accounts. Some customers run on AWS, some on Google Cloud, and some on Microsoft's platform. The team wants Claude's replies held to a JSON schema and worries that it will need a hand-written parser wherever that ability is missing.

Structured outputs, the Claude feature that constrains a reply to a JSON Schema, has stable status on each of these platforms:

- Claude API
- Amazon Bedrock, including bedrock-runtime
- Claude Platform on AWS
- Claude Models on Google Cloud, both Anthropic managed and Google managed
- Microsoft Foundry

The invoice reader can therefore be designed around a schema for customers on any of them. The team should note which model each customer uses, since some schema rules and limits differ on Claude 5.5 and earlier models.